**The 300-second limit on holding a key in the Claude API**

Three hundred seconds is the longest that a single key hold can last in the Claude API's beta computer toolset. The limit applies to the numeric `duration` field, which is measured in seconds. Beside it, the string field `text` states which key or key-combination is held. Together these two fields make up `BetaComputerHoldKeyInput`, the input of the `hold_key` action. An input at the maximum is written as follows:

```json
{ "duration": 300, "text": "Down" }
```